Base44 is an app-building platform made for people who don't write code. A user describes the application they want in natural language, and Base44 turns that description into a fully functional app with a backend, a database, user logins and analytics. The company is now part of Wix. Anthropic profiles Base44 in a Claude Platform customer case study about non-technical builders creating apps with Claude.